**`POST /v1/deployments`**

`POST /v1/deployments` creates a scheduled deployment in Claude Managed Agents, an object that starts sessions on a cron schedule. The request passes these fields:

```
name
agent            (id or pinned)
environment_id
initial_events
schedule:{type:"cron", expression, timezone}
```

`initial_events` start the work of each run and must contain at least one `user.message` or `user.define_outcome`. They may also include `system.message`, an event type that a session's `initial_events` do not accept.